Prompt leak protection covers measures meant to keep sensitive information in a Claude prompt from being exposed. Guidance from July 2024 framed the decision to add it as a balance between two factors. One is the risk that a leak actually reveals sensitive information. The other is the impact on model performance that comes from the complexity such protection adds.